**Is it fair to say Tailwind can make layout bugs harder to diagnose, even though it makes layouts faster to write?**

Yes, and Anthropic's article "Build responsive web layouts" makes the same point about CSS frameworks in general. Frameworks abstract away the underlying CSS, which can make debugging layout issues more difficult. When a Tailwind layout breaks at a specific viewport width, understanding the cause takes two steps. The developer first translates the utility classes, such as `lg:flex-row` or `lg:grid-cols-3`, back to the CSS properties that they stand for. The developer then has to understand how those properties interact with one another.